After a bad upgrade of another service last year, Samuel never changes a server without a way back. His usual habit is to archive the whole configuration folder into his home directory.

For Claude Code's self-hosted Agent Proxy on a VM, the rollback record is more selective. He first prints the Claude Code version as the proxy's account, using his unit's account and path:

```bash
sudo -u agent-proxy -H /var/lib/agent-proxy/.local/bin/claude --version
```

He records that version along with the unit (the proxy's systemd service file), the settings, the request hook, and the file owners and modes. Then, as root, he copies the unit, its drop-ins, and any hooks folder or `EnvironmentFile=` file the unit names into a folder that only root can read or write. The key and certificate authority (CA) files are omitted from those copies.